While maintaining an internal reference table of Claude Platform features, a developer at a furniture maker reaches the row for reading assembly instructions from PDF files. One column records each feature's data retention status, and the draft cell just says "yes".

The feature in that row is Claude's PDF support, which lets Claude answer questions about the text, pictures, charts and tables in a PDF. It is eligible for zero data retention, abbreviated ZDR. A bare "yes" leaves out a condition, though: restrictions apply to Covered Models. The ZDR status of a PDF request therefore can't be read from the feature alone, since the model matters too.

An accurate entry is "ZDR eligible; restrictions apply to Covered Models". For each model that the instruction reader uses, the developer should check whether it is a Covered Model and which restrictions come with that.